Nobody at a kitchen-design configurator company trusts the spreadsheet that says which Claude workspaces share the company's encryption key; it was last edited months ago. After a key alert, an engineer needs a current answer and proof that each workspace works.

On the Claude API, the workspace list holds the mapping for a customer-managed encryption key (CMEK). After an `external_key.failed` or `external_key.recovered` event from organization webhooks (beta), the check has three steps:

1. List workspaces with `include_default=true`.
2. Keep those whose `external_key_id` matches the key's ID, the `ekey_` value in the event's `data.id`.
3. Send a Messages API request in each, using an API key that can act in that workspace.

A successful request can mean that the key stopped working less than an hour ago, so after `external_key.failed` he repeats it an hour later.